**Q: Does the Go SDK only have broad error types like `shared.RateLimitErrorObject`, or are there more specific ones?**

More specific ones exist. Besides its error objects, the `shared` package of the Anthropic Go SDK defines `shared.ErrorDetailsUnion` and many error-details response types, recognizable by names that end in `ErrorDetails`. Some of them are:

- `shared.ClaudeCodeVersionTooOldErrorDetails`
- `shared.CMEKKeyDisabledErrorDetails`
- `shared.EnforcedSpendLimitReachedErrorDetails`
- `shared.InferenceGeoRequiredErrorDetails`
- `shared.OrganizationOnHoldErrorDetails`
- `shared.RampLimitExceededErrorDetails`
- `shared.RequestBodyTooLargeAfterDecodingErrorDetails`
- `shared.SandboxEgressRestrictedErrorDetails`
- `shared.SkillNameTakenErrorDetails`

This list is a sample, and the package holds further types with the same suffix. The suffix separates the two families: broad types such as `shared.RateLimitErrorObject` end in `ErrorObject`, while these end in `ErrorDetails`.